`ANTHROPIC_ORGANIZATION_ID` holds the UUID of an Anthropic organization and is one of three settings that the Anthropic SDK needs to run Workload Identity Federation (WIF) with no constructor arguments. WIF exchanges an identity provider's JWT for a short-lived Anthropic token. The other two settings are `ANTHROPIC_FEDERATION_RULE_ID`, a tagged ID of the form `fdrl_...`, and the JWT, given through `ANTHROPIC_IDENTITY_TOKEN_FILE` or `ANTHROPIC_IDENTITY_TOKEN`. All three must be present, or the direct environment-variable path stays inactive.

```bash
export ANTHROPIC_FEDERATION_RULE_ID="fdrl_..."
export ANTHROPIC_ORGANIZATION_ID="<organization UUID>"
export ANTHROPIC_IDENTITY_TOKEN_FILE="/var/run/secrets/anthropic.com/token"
```